**Decision guide: tool or Skill for a Claude API feature?**

Two mechanisms extend Claude in an application built on the Claude API, and they solve separate problems. Ask which of these is missing from your feature.

**Claude needs to reach data or take an action.** Choose a tool. Tools connect Claude to data and actions, as in "send this email" or "look up this code section." Claude makes the tool call, and something else does the running. The question a tool answers is what Claude can do.

**Claude needs to follow your method.** Choose a Skill, which is a folder of instructions, scripts, and resources centered on a SKILL.md file. A Skill teaches a procedure, for instance "generate the daily status report following this template." Claude treats it as a playbook, reading it and following it. If the Skill bundles scripts, following the playbook sometimes means Claude runs them itself. The question a Skill answers is how you want the work done.

These signs point toward a Skill:

- Your team has its own format or process, such as a status report layout, a review checklist, or a style of release notes, and output should come back in that shape.
- How the task is done matters as much as what gets done.
- Many users share one feature and should receive consistent results.

The last sign is common in production apps. Consider a daily status report endpoint in a project management app. When a Skill backs that endpoint, each project manager receives the same structure and tone, with identical sections in identical order, and nobody has to copy and paste a template into a prompt.